Claude Desktop can allow an SSH session to any host during a period when it doesn't have the organization's settings. That gap opens when the approved-host list, `sshHostAllowlist`, is set only in server-managed settings. To address it for users who sign in with a Claude account, an admin puts the same list in managed settings on each computer. The other two SSH keys, `sshConfigs` and `disableDesktopLocalSessions`, follow the same pattern: organizations that deliver server-managed settings set them in both places.